`agent_toolset_20260401`, the agent toolset in Claude Managed Agents, holds only six tools on Amazon Bedrock: `bash`, `read`, `write`, `edit`, `glob` and `grep`. The `web_fetch` and `web_search` tools are missing from it there, because Amazon Bedrock does not support them. This limit applies to agents configured through the beta Managed Agents API for Amazon Bedrock.